A "Page X of Y" line in a Word file made with the `docx` library needs two special runs: `new TextRun({ children: [PageNumber.CURRENT] })` for X and `new TextRun({ children: [PageNumber.TOTAL_PAGES] })` for Y. The DOCX Library Tutorial in Anthropic's resume-generator demo (claude-agent-sdk-demos) joins them with plain text and assigns the Paragraph per document section through a `Footer`. Top-of-page text works the same way, as `headers: { default: new Header({ children: [...] }) }`.

```javascript
footers: {
  default: new Footer({ children: [new Paragraph({
    alignment: AlignmentType.CENTER,
    children: [new TextRun("Page "), new TextRun({ children: [PageNumber.CURRENT] }), new TextRun(" of "), new TextRun({ children: [PageNumber.TOTAL_PAGES] })]
  })] })
}
```